**Q: I've just installed the TRES Finance plugin for Claude Code. If I say "show my rollup rules", what kind of answer should I expect to see?**

Expect a numbered markdown table. The plugin's tres-rollup-rules skill, which handles the rules that aggregate repetitive sub-transactions into one daily or monthly entry, tells Claude to show each rule's Name, ID, Status, Interval and Date range. A rule without a date range is shown as "indefinite". Each row also carries the rule's key filters: the wallet, the asset, the direction, the fees setting and any optional filter that the rule uses. A request only to see rules ends there, because the skill routes it to the listing and then stops without running its discovery pipeline.